**Design note: no cleanup job for workflow run threads**

*Context.* Our client for Claude Managed Agents (beta) runs sessions in which the agent starts dynamic workflow runs. The server creates threads for each run on demand, with the ordinary `type` `session_thread`. We considered a job that archives these threads as they go quiet.

*Decision.* The client observes run threads and does not manage them.

*Reasons.*

The server already archives them. Each thread is archived no later than the end of its run, and sometimes as soon as it returns its result or the run finishes with it. An archived thread has status `terminated`.

The job would mostly fail. Archiving a thread while its run is open returns a 400 with `error.details.error_code: "workflow_run_open"`, unless the server has archived that thread already.

No capacity is gained, because a run's threads aren't counted against the session's 25-child-thread limit.

Quiet doesn't mean finished. A run's thread with status `idle` can still continue. The signal that it is done is `session.thread_status_terminated` on the primary stream, and even that doesn't reveal whether a result was returned, because no event records a thread's result to the workflow.

*Consequences.* The client may list, read and stream run threads. It can't send them input or interrupt them by ID, so the cancel control asks the agent to stop the run instead of targeting threads. Code that answers calls from threads must also tolerate early termination: when the server archives a thread that is still running or waiting on our client, at the run's end or earlier, it stops the thread first, and any call from that thread still waiting on us is void.